With eval results for a crossword clue generator stored in a database, a puzzle publisher's engineer wants to export them into the HTML report format used for Claude API hillclimb evals. She needs to know which keys go at the outermost level of the file.

That file is `state.json` in hillclimb state schema v2: JSON with `snake_case` field names. A custom adapter, the piece that turns run data into this state, writes an object of this shape:

```ts
{
  schema: "hillclimb/v2",
  metrics: Metric[],          // required
  variants: Variant[],        // required
  examples: Example[],        // required
  source?: { path, n_files, content_sha, generated_at },
  perf_fields?: PerfField[],
  metrics_md?: string,
  summary?: { narrative?, best_variant?, headline_metric?, test?, val?, train? },
}
```

The identifier string is `"hillclimb/v2"`. Her exporter must fill the three required arrays, while `source`, `perf_fields`, `metrics_md` and `summary` can wait until she has provenance, runtime columns, a rubric or a summary to report.